**Q: I assumed a teaser should tell buyers as much as possible so they're ready to commit. Is that how Anthropic's Investment Banking plugin treats it?**

No, the plugin's teaser skill takes the opposite view. According to the skill, which lives in the anthropics/financial-services repository, the job of a sell-side teaser is "to generate interest, not close a deal", and so the page should be kept tight and compelling. Its guidance is that less is more. The skill says a good teaser makes buyers want to sign the NDA, the non-disclosure agreement, in order to learn more. That fits the format it prescribes: a single anonymous page designed to gauge buyer interest before the NDA is executed.